**`/code-review` in Claude Code**

`/code-review` is the Claude Code command that acts as a second reviewer on a change before you commit it. It reviews the change in a clean context, with none of your session's history, and reports what it finds.

```
/code-review
```

The command edits nothing unless you ask it to, so you decide what happens with each finding.